**Which mouse actions a desktop automation has to handle**

Priyanka maintains software for a small freight broker and is wiring Claude up to an old dispatch program that has to be operated by mouse. Before writing her handler, she wants to know which pointer actions can turn up as tool calls.

In the Claude Messages API, the `computer` toolset (marked `toolset_name: "computer"`) includes these mouse tools, and each one has its own tool use block type, the object that carries a call to that tool:

- `left_click`: `ComputerLeftClickToolUseBlock`
- `left_mouse_down`: `ComputerLeftMouseDownToolUseBlock`
- `left_mouse_up`: `ComputerLeftMouseUpToolUseBlock`
- `middle_click`: `ComputerMiddleClickToolUseBlock`
- `mouse_move`: `ComputerMouseMoveToolUseBlock`
- `right_click`: `ComputerRightClickToolUseBlock`

Every one of these types has a fixed `name` value, so Priyanka can check that `toolset_name` is `"computer"` and then branch on `name`. The six are not the whole toolset, which also has tools such as `double_click` and `left_click_drag`.